**Q: I want my Claude Code hook to tell Claude that a file it just touched is generated. Where in the JSON does that note go?**

Put it in `additionalContext`, the field that passes a string into Claude's context window, and nest that field inside `hookSpecificOutput` next to the event name. For a `PostToolUse` hook, exit 0 and print this to stdout:

```json
{
  "hookSpecificOutput": {
    "hookEventName": "PostToolUse",
    "additionalContext": "This file is generated. Edit src/schema.ts and run `bun generate` instead."
  }
}
```

`hookSpecificOutput` requires `hookEventName`, set to the name of the event. Print nothing except the JSON object, since for a hook that isn't async, any other text on stdout keeps Claude Code from reading the object as JSON. The string is capped at 10,000 characters.